**One starting mode for a single project**

When terminal sessions in one codebase should all open in the same Claude Code permission mode (the setting for what Claude does without asking), put the choice in that project's `.claude/settings.json`. Any mode works except two: a project file can't start terminal sessions in `bypassPermissions` or `auto`. Conversations begun in the VS Code extension are unaffected, because the extension doesn't read project settings for this purpose. The key to set is `permissions.defaultMode`.